**What does the server send back when one entry in a FHIR transaction is invalid, and how do I find which entry caused it?**

In the bundle reference of the `fhir-developer` skill, from Anthropic's Claude for Healthcare plugin, a failed transaction returns HTTP 400 Bad Request and the entire transaction is rolled back. The body is an OperationOutcome, a resource that lists the issues found. The reference's example concerns a missing Observation.status:

```json
{
  "resourceType": "OperationOutcome",
  "issue": [{
    "severity": "error",
    "code": "required",
    "diagnostics": "Observation.status is required",
    "expression": ["Bundle.entry[1].resource"]
  }]
}
```

Here the issue has severity `"error"` and code `"required"`, and `"diagnostics"` gives a readable message. The `"expression"` field locates the problem, pointing to the failing entry at `Bundle.entry[1].resource`.